Every Claude call in a houseplant-care app passes through a logging function set on the Python client. The developer adds a stopwatch to the watering-schedule call alone and needs to know which function ends up on the outside.

These functions are Anthropic SDK middleware: code that runs before a request is sent and after its response arrives. Here `logging_middleware` and `timing_middleware` are the developer's own functions.

```python
client = Anthropic(middleware=[logging_middleware])

message = client.with_middleware(timing_middleware).messages.create(
    model="claude-opus-5-6",
    max_tokens=1024,
    messages=[{"role": "user", "content": "How often should I water a fern?"}],
)
```

Middleware added for one request goes after the client's middleware, so logging wraps timing: it starts earlier and ends later. All the SDKs work this way except C#, where the request gets a whole new handler list. In Python, `with_middleware()` returns a copy that shares the client's HTTP client, so the copy should not be closed.